Smaller backlogs, less time spent on manual processing, faster answers for customers, quicker resolution of critical issues, and more accurate and traceable decisions are the outcomes that an Anthropic customer story reports for a fully licensed digital bank after it brought in Claude. The reductions in processing time and backlog are described as significant. The bank is N26, which operates in 24 European markets.